The Ping Identity SSO/SCIM email mismatch occurs when the email that PingOne or PingFederate provisions to Claude through SCIM differs from the email it asserts during single sign-on. It applies to Claude Enterprise plans and to Console organizations that use SCIM provisioning. Team plans are outside its scope: they have no SCIM provisioning, so there is no SCIM-provisioned email for the SSO email to disagree with.